**Telling when a response is over and how it ended (Agent SDK)**

An application that sends several messages to one open Claude Agent SDK session through streaming input needs two facts about every response: that it has finished, and whether it finished normally. One message carries both, in TypeScript and in Python. Its arrival marks the end of the response, and a value such as `success` or `error_during_execution` describes the ending. This is the result message, and the value is in its `subtype` field. In Python, with `client` as a `ClaudeSDKClient`:

```python
async for message in client.receive_response():
    if isinstance(message, ResultMessage):
        print(message.subtype)
```